Landbot is a plugin in the Claude Marketplace, the listing of plugins on claude.com. The company Landbot made it, and the entry carries the label "Anthropic verified". Its stated function is to let a user build and publish AI agents and chatbots in Landbot from the coding agent that the user works in. Both steps, creating an agent or chatbot and publishing it, are named in the plugin's description.